**Data location outside the US and the Bundle plugin warning**

Where an organization keeps its data bears on whether it can add plugins to a Claude Tag Bundle, which loads them into Claude's sessions in Slack. The beta Claude Tag API, open to Claude Enterprise organizations only, carries a warning that some organizations can't add plugins. If your data is stored outside the US, that warning points at you, because such storage places an organization in the category that Claude Tag calls "organizations with restricted changes."